On a surface that has no `claude` CLI, the Contract Reasoning skill still needs every contract read, so an agent takes over the entire sweep there. Where the CLI is available, that same agent has a smaller role and only picks up documents left unfinished by the direct sweep. Anthropic's Claude for Healthcare plugin, an experimental release, defines this reader agent in `agents/documents-reader-mcp.md`.